An attendee with a gap between two sessions could drop in on a demo, but anyone who wanted office hours needed to sign up beforehand. Both options ran through the whole day, alongside the scheduled sessions. This was the arrangement on the agenda for Code w/ Claude 2026 Tokyo.